**A hand-kept tester list for a warehouse inventory assistant**

Four shift supervisors are trying out an inventory assistant that a logistics developer built on Claude. Their names sit in a spreadsheet, and the developer has no plan yet for opening the app to everyone, altering it later, or retiring it.

The assistant uses Linked billing, part of Claude Platform OAuth, and Linked billing has a step for each of these needs. The developer can add test users, which here means the four supervisors. When the trial is over, the developer can publish the app. Changing the app and deleting it are available steps as well.

The rollout plan has to allow for the beta. Claude Platform OAuth is a Beta Service, meaning prerelease software. Its endpoints, parameters, and behavior can change during the beta, and it might not be suitable for production use.